Priyanka leads a twelve-person engineering team that has started using coding agents, but each developer runs them alone, and planning happens in scattered documents. She wants one place where people and agents work on the same software from the first plan to the release.

One option on Claude Marketplace is Grok Build, listed as an AI coding platform "Powered by Claude". The listing says it is designed for teams and agents to build software together, which matches what Priyanka is after. It describes the work in three steps: a team plans in shared projects, scales with cloud agents, and ships securely to production. Applied to her group, planning would move into shared projects, larger workloads would go to cloud agents, and the path would end in a production release.